**I'm setting up Claude Code and I'm fuzzy on timing. Does all the extension stuff get pulled in at session start?**

No, each piece has its own loading rule, according to Anthropic's article "How Claude Code works in large codebases". CLAUDE.md context files load every session. Hooks, which are scripts that run at key moments, are triggered by events. Skills, meaning packaged instructions for specific task types, load on demand when they are relevant. Subagents, which are separate Claude instances for specific tasks, load when invoked. Plugins, language server protocol (LSP) integrations and MCP servers are always available once configured. The article adds two clarifications: LSP is accessed through the plugin layer, and subagents are a delegation capability rather than a configured extension point.